**Q: If I design five screens with Subframe and come back for a sixth, do my earlier choices carry over? I'd heard that they do.**

You heard correctly, going by Subframe's listing in the Claude marketplace. The listing describes two mechanisms. First, Subframe learns your preferences. Second, it has design documents, which record the decisions you have made so that new screens build on them. A sixth screen would therefore draw on the decisions recorded while you designed the first five. Design documents are objects that the plugin manages, and its tools include `delete_design_document` for removing one.